**My RAG search gives similarity scores, and I've been reading them as 0 to 1, with 0 meaning "opposite." Is that how cosine similarity works?**

Not quite. Cosine similarity, the cosine of the angle between two embedding vectors, ranges from -1 to 1, and 0 sits in the middle of that scale. Read the scores this way:

- **Close to 1:** the embeddings are very similar.
- **Close to 0:** the vectors are perpendicular, which means unrelated.
- **Close to -1:** the embeddings are completely opposite.

When a retrieval-augmented generation (RAG) pipeline picks context for Claude, a chunk scoring 0.983 against the user's query is clearly a better match than one scoring 0.398. A score near 0 tells you that the chunk is unrelated to the question, not that it opposes it.